The Resources tab of a Claude Security project is where its repositories are managed, up to a maximum of eight. Each repository is either in scope, meaning Claude scans it and reports findings, or context only, meaning Claude reads it during scans but reports no findings in it. Both kinds count toward the eight. Claude Security is in beta on Enterprise plans.